**`role` and `list_roles` read and update scopes in Zoom Phone**

`phone:read:role`, `phone:update:role` and `phone:read:list_roles` are Zoom Phone granular OAuth scopes in the Phone Roles group. The first is for Get role information and the second for Update a phone role. The third is shared by two endpoints, List phone roles and List phone role targets. The Zoom plugin in Anthropic's knowledge-work-plugins repository lists each in `granular-scopes.md` with `:admin` and `:master` variants.

```
phone:read:role:admin
phone:update:role:admin
phone:read:list_roles:admin
```